**A conversation about a Bundle that had filled up**

Priya and Tomás administer Claude Tag for a Claude Enterprise organization. They use the Claude Tag API, a beta for such organizations only, enabled per request with `anthropic-beta: experimental-claude-tag-2026-10-21`.

**Tomás:** My script hit two errors on the same Bundle. Adding a credential gave `credential_limit_exceeded`, and adding a domain entry to allow one more host gave `domain_limit_exceeded`.

**Priya:** Those are separate limits. What did the first message say?

**Tomás:** "the bundle holds as many credentials as it can", with status `400`.

**Priya:** Then you have two choices. Delete one of the Bundle's credentials before adding yours, or put the new credential in another Bundle.

**Tomás:** Is it the same for the domain entry?

**Priya:** Deleting an entry first works there too, but you may not need a new entry. Look for an existing one with the action, ports, methods, and paths that you want for this host, and add the host to it.

**Tomás:** There's an allow entry, but its paths differ from what I need.

**Priya:** Then it isn't a fit. All four have to be what you want. Find another entry or free up room by deleting one.

**Tomás:** Before I delete things, I want to see how our support channel is configured.

**Priya:** Read what applies in that channel. It lists each setting and where the setting comes from.

**Tomás:** And afterward?

**Priya:** Check the Claude Tag Activity Feed events. They show which settings your change touched.